For a smart-home agent that checks sensors and flips switches through tools, the developer wants the backup model's thinking configured around tool calls and writes this entry:

```json
"fallbacks": [
  {"model": "<permitted fallback model>", "thinking": {"type": "between_tools"}}
]
```

The Claude API returns a 400 `invalid_request_error`:

```text
fallbacks.{index}.thinking: `thinking.type` "between_tools" cannot be set on a fallback entry; set it on the top-level `thinking` instead
```

The entry belongs to server-side fallback, the beta (header `server-side-fallback-2026-07-01`) that retries a refused request on another model. Entries may carry a `thinking` field, but an entry's own `thinking` cannot have the type `between_tools`. The developer has two options: move `between_tools` to the request's top-level `thinking`, or keep a `thinking` setting on the entry and give it another type.